**Is writing the marketplace's value onto a plugin a no-op?**

*My sync script for the Claude Enterprise Plugins API copies the marketplace default into each plugin's organization-wide installation setting. Same value, so no effect, right?*

It has an effect: setting an organization-wide value stops the plugin from inheriting its marketplace's default, so later changes to the default no longer determine that plugin's value.

A plugin with no organization-wide setting of its own, including one just created through the API, takes the marketplace default, or `not_available` when no default is set. While the value comes from the marketplace default, the plugin shows `organization_installation_preference_inherited: true`. To undo what your script did, remove the organization-wide setting, which returns the plugin to the default.